**Four things to write down before time off**

"Marta is covering" names the stand-in. "The billing migration is waiting on legal" gives the status of a piece of work. Mentioning that the onboarding runbook is pinned in the channel tells people where to look, and "leave the pricing config alone until I'm back" marks what is on hold. Those four elements (coverage, status, pointers and holds) make up a handoff message, which you post and pin in your personal Slack channel with Claude Tag so that Claude can answer from it during your absence.